**Q: I write custom agents for Claude Code and want tighter control: block certain tools, set permission behavior, preload skills. Which fields were added for that, and when?**

Three additions from late 2025 cover those needs. Claude Code 2.0.30 (October 30, 2025) added the `disallowedTools` field to custom agent definitions, which blocks tools explicitly. Claude Code 2.0.43 (November 18, 2025) brought the other two: a `permissionMode` field for custom agents, and a skills frontmatter field that declares which skills should auto-load for subagents. Explicit tool blocking therefore dates from 2.0.30, while the agent's permission mode and automatic skill loading date from 2.0.43. An agent definition that uses all three depends on the later of those releases.